**Are custom claims mandatory for Okta federation with the Claude API, and if I add one, how does Anthropic use it?**

They are optional. The basic Workload Identity Federation rule matches the Okta token's `sub` claim, which is the service app's Client ID, and needs no extra claim.

A custom claim is for cases where you want to match on something other than the Client ID. The change has an Okta half and an Anthropic half. In Okta, open the authorization server's **Claims** tab and add the claim to the access token. In the Anthropic federation rule, match on that claim with either the `claims` map or a `condition` written in Common Expression Language (CEL).